A data analyst keeps one terminal conversation open all day. She debugged a chart script in the morning and now wants help with an unrelated SQL migration, and she suspects the morning's material is still tagging along.

It is. Lydia Hallie's article "Maximizing the value of your Claude Code sessions" (August 14, 2026) recommends clearing between tasks:

```
/clear
```

This stops prior irrelevant context from being sent back to the model, which can reduce token usage.

Some material is loaded before she types anything at all. To see it, Hallie suggests running this command once in a fresh Claude Code session:

```
/context
```

It shows what is loaded, such as the `CLAUDE.md` file and MCP tool definitions, so the analyst can cut out anything unnecessary.